A recruiter asks a developer friend for three things: a reminder whenever she stars a candidate's message, a note when she tags one, and a morning greeting at a fixed hour. The friend assumes inbox automation can only react to new mail.

Listeners in the email-agent demo (Anthropic's claude-agent-sdk-demos repository) react to more than that. A listener is an event-driven TypeScript script, and the `event` field of its `config` takes one of six `EventType` values:

```typescript
export type EventType =
 | "email_received"        // New email arrives
 | "email_sent"            // User sends an email
 | "email_starred"         // Email is starred
 | "email_archived"        // Email is archived
 | "email_labeled"         // Label added to email
 | "scheduled_time";       // Time-based (cron)
```

Her three requests map to `email_starred`, `email_labeled` and `scheduled_time`. Since a `config` names a single event, the friend writes three listeners. The cron schedule for `scheduled_time` is configured in the scheduler implementation rather than in `config`.